# Code review: file placement in a new Claude Code plugin

A developer submitted these files for a new Claude Code plugin called `team-tools`, reporting that the subagent and the MCP server never loaded:

```text
team-tools/.claude-plugin/plugin.json
team-tools/.claude-plugin/agents/reviewer.md
team-tools/commands/deploy.md
team-tools/hooks/hooks.json
~/.claude/.mcp.json
```

**Comment 1, blocking.** `reviewer.md` sits inside `.claude-plugin/`. That folder is for `plugin.json`, the manifest, and nothing else. Claude Code doesn't load components saved there. Subagents belong in `agents/` at the top of the plugin, one Markdown file each.

**Comment 2, blocking.** The MCP server definitions are at `~/.claude/.mcp.json`, a location that doesn't load. The plugin root is the plugin's own directory, here `team-tools/`, and `~/.claude/` itself is not a plugin root. Move `.mcp.json` into `team-tools/`.

**Comment 3, suggestion.** Flat Markdown files under `commands/` are the older form of skills. Since this plugin is new, use `skills/`, where every skill gets a directory holding a `SKILL.md` file.

**Comment 4, check.** The path `hooks/hooks.json` is correct. Confirm that the file has a top-level `"hooks"` key. What goes under that key matches the shape of `hooks` in a settings file, so configuration moved over from settings needs that key around it.

The corrected layout:

```text
team-tools/.claude-plugin/plugin.json
team-tools/agents/reviewer.md
team-tools/skills/deploy/SKILL.md
team-tools/hooks/hooks.json
team-tools/.mcp.json
```

These five locations, together with the older `commands/`, are the ones most Claude Code plugins start with.